Safety Case and Transcript storage is one of two routes by which your team can read retained copies of API requests and responses under Enterprise Frontier Safeguards (EFS), in beta on Claude Platform on AWS. The other route is Anthropic flagging a copy for your review. Such copies may be kept, once the organization has EFS access, by workspaces configured to retain data in Anthropic-managed storage or in your own bucket. Later changes to workspace or organization settings do not remove copies already kept.